**Review notes: a coding agent's pull request for `anthropic` Python SDK 1.x**

The pull request bumps the dependency but leaves this 0.x code in place. It uses the beta tool runner, `client.beta.messages.tool_runner()`, and a constant from the agent toolset:

```python
from anthropic.lib.tools.agent_toolset import READ_MAX_BYTES

runner = client.beta.messages.tool_runner(
    ..., compaction_control={"enabled": True, "context_token_threshold": 30_000}
)
```

**Blocking: the import.** `READ_MAX_BYTES` is gone from 1.x. Import `DEFAULT_MAX_FILE_BYTES` from `anthropic.lib.tools.agent_toolset` and change every reference.

**Blocking: `compaction_control`.** This argument drove client-side compaction, which 1.x removed in favour of server-side compaction. The replacement is a `compact_20260112` edit in `context_management`, sent with the `compact-2026-01-12` beta.

**Blocking: the threshold.** Normally `context_token_threshold` is copied into the `value` of the edit's `input_tokens` trigger. A straight copy is wrong here, because 30,000 sits below the API minimum of 50,000. Set 50,000 and mention the raise in the pull request description.

```python
from anthropic.lib.tools.agent_toolset import DEFAULT_MAX_FILE_BYTES

runner = client.beta.messages.tool_runner(
    ...,
    betas=["compact-2026-01-12"],
    context_management={"edits": [{"type": "compact_20260112", "trigger": {"type": "input_tokens", "value": 50_000}}]},
)
```

**Blocking: history handling.** The author notes that the loop around the runner rebuilds `messages` on its own and keeps only the text from each reply. Under server-side compaction that filter would discard compaction blocks. The loop has to append the whole of `message.content`, with those blocks left in.